The **List price** column belongs to the **Spend by channel** table at `claude.ai/analytics/claude-tag`, the analytics page for Claude Tag (Claude in Slack). It gives each channel's spend for the current month at list price, and it includes usage that a promotional credit covered. The column matters because the usage page at `claude.ai/admin-settings/usage/claude-tag` leaves credit-covered usage out of its count and displays it as $0.00.